`colleague-lookup` is the skill in the RingCentral plugin for Claude that finds a colleague. It accepts four kinds of search detail: name, department, job title or phone number. The lookup runs across two places, the company directory and the authenticated RingEX Phone user's personal contacts. When more than one person matches, the skill disambiguates between them.